Tomás, a QA engineer, wants to know which mistakes in a generated moderation ruleset can be detected without running any ads through it. He has three suspects: a misspelled field name, a category that isn't on the list, and a location test in the wrong place.

The static checker `validate_document` from the Claude Cookbook guide "Content policy enforcement with Claude" (Python) catches all three. It reports an invented field such as `creative_has_disclamer`, an enum value outside its allowed set such as `liquor` for `ad_category`, and a context key such as `state` inside `when`. A rule's `when` describes the violation and may use only extracted fields; placement context belongs in `scope`. With a deliberately corrupted ruleset in `broken`, he calls:

```python
validate_document(broken, schema, context_schema)
```

One message begins `bad2.when: 'liquor' not in enum for 'ad_category'` and lists the allowed values. In a live compile, these exact messages go back to Claude to fix.